Writing TypeScript for a warehouse inventory client, Mei keeps one loose object type for background jobs with every field optional, and she never knows which fields to expect.

The MCP Tasks Extension gives her a precise union instead. SEP-2663 (created 2026-04-27, Final; the current MCP specification is the authority on later changes) defines `DetailedTask`, which `tasks/get` responses and `notifications/tasks` notifications use to deliver a task's complete state:

```ts
export type DetailedTask =
  WorkingTask | InputRequiredTask | CompletedTask | FailedTask | CancelledTask;
```

Each member extends `Task` and inlines the payload for its status. `InputRequiredTask` adds `inputRequests`, `CompletedTask` adds `result`, and `FailedTask` adds `error`. `WorkingTask` and `CancelledTask` add no payload field at all. Mei can switch on `status` and read the matching field, and the same handling covers both polled responses and notifications.